An organization can get vulnerability findings from Claude Mythos 5 without having access to that model, because the scans run inside Anthropic's own infrastructure against a GitHub repository the organization connects. Findings arrive already validated, each with a confidence rating attached, and any suggested patch is opened, reviewed and applied in Claude Code on the web. Anthropic's AI-native SDLC playbook (August 2026) describes this service, Claude Security, as the hosted way to scan a codebase on a schedule.